An Enterprise admin finished setting up Claude Science (beta) in Claude, yet the geologists say that none of the scientific add-ons are active for them. Earlier, he had restricted the old desktop app to certain roles.

That earlier restriction explains it. In Enterprise set-up, if the standalone Claude Science app was limited by role, **Only certain groups** starts selected. When an admin keeps that option, no connectors are added, and no plugins turn on until groups are added at the end of set-up. He kept the option and skipped adding groups.

Groups can be added later. He goes to **Organization settings > Claude Science** and selects **Set access** next to each set of plugins, adding the geologists' group to the sets they need.